**Asking about a company through Common Room**

A sales rep who types "who are we missing at [company]", "what's the tech stack at [domain]" or "pull up signals for [account]" is asking an account-level question. Requests like these, along with "research [company]", "tell me about [domain]" and "who's on the buying committee at [company]", need Common Room data about one company, even one the workspace does not hold yet. The skill that handles them is `account-research`, part of the partner-built Common Room plugin in Anthropic's knowledge-work-plugins repository on GitHub.